Farah manages grant summaries at a research foundation. Her results script for a bulk Claude job looks for either an answer or an error on every line, and it throws a missing-key exception on lines that have neither.

Those lines are canceled or expired requests. In the Claude API's Message Batch results, a `MessageBatchCanceledResult` and a `MessageBatchExpiredResult` each consist of nothing but a `type` field, set to `"canceled"` or `"expired"`. That one word is the reason the request's processing was not attempted, and there is no `message` or `error` field beside it:

```json
{"custom_id": "grant-017", "result": {"type": "canceled"}}
{"custom_id": "grant-018", "result": {"type": "expired"}}
```

Farah's script should check `result.type` first and, for these two values, simply record the `custom_id` and the reason.